**My long-running agent used `compaction_control` on the tool runner to keep context under control. What replaces it in the `anthropic` Python SDK 1.x?**

Server-side compaction replaces it. `compaction_control` drove compaction from the client, and 1.x removed that argument from `client.beta.messages.tool_runner()`. You now enable the `compact-2026-01-12` beta and add a `compact_20260112` edit to `context_management`:

```python
# 0.x
runner = client.beta.messages.tool_runner(..., compaction_control={"enabled": True, "context_token_threshold": 100_000})

# 1.x
runner = client.beta.messages.tool_runner(
    ...,
    betas=["compact-2026-01-12"],
    context_management={"edits": [{"type": "compact_20260112", "trigger": {"type": "input_tokens", "value": 100_000}}]},
)
```

The `trigger` sets the input-token count for compaction and takes over the number from your old `context_token_threshold`, subject to an API minimum of 50,000. Spell the two identifiers carefully: the beta name uses hyphens, while the edit type uses an underscore.